Two lookups arrive close together in a museum's exhibit-guide agent: one for a painting's location, one for gallery hours. The developer has both answers and wonders how to say which reply belongs to which request. His draft labels each reply with the function's name and passes the answer as a bare string.

Claude Managed Agents matches replies by event ID. Each request for a custom tool, meaning a function his own code runs, appears as an `agent.custom_tool_use` event with an `id` such as `sevt_abc123`. The `user.custom_tool_result` event that answers it puts that `id` in `custom_tool_use_id`. Its `content` field is an array of content blocks, so text goes inside a block. With the TypeScript SDK:

```typescript
await client.beta.sessions.events.send(session.id, {
  events: [
    {
      type: "user.custom_tool_result",
      custom_tool_use_id: event.id,
      content: [{ type: "text", text: "Gallery 4, second floor." }],
    },
  ],
});
```